A user profile ID identifies the end customer that a request to Claude is attributed to, and it travels with the request when you use Claude through a cloud platform. How that ID gets validated depends on the platform. Some of the cloud platforms offering Claude check it on every request, but this per-request checking is not a behavior shared by all of them.